A file name like "Comps_v1_2024-12-15" shows dated version control for a comparable company spreadsheet, one of several practical tips alongside building templates once for reuse and asking another person to review formulas. Before the work is finished, statistics ranges and quartile logic are confirmed, sanity checks are run, formula references are verified, `#DIV/0!` and `#REF!` errors are checked for, results are compared with known benchmarks, and a date stamp is added. This guidance comes from the comps-analysis skill that Anthropic ships in the market-researcher plugin of its financial-services repository.